Every morning, product manager Luis logs in to check how much his summarization feature has spent on the Claude API. He does not want to cap it. He just wants to hear when the total reaches a figure he has in mind.

An email notification on the feature's Workspace replaces that daily check. A Workspace is a space in a Claude Console organization that separates API resources by use case, and it can have an email notification that is sent when its spend reaches a specific amount.

Luis goes to the Workspaces page at platform.claude.com/settings/workspaces and selects the summarization Workspace. In the panel that opens he clicks "Spend limits," then selects "+ Add notification" under Email notification and sets the amount. The "Change limit" option under Monthly limit, in the same place, is the separate control for setting a spend limit.